A newsroom assistant has a finder tool that tells Claude which publishing tools to use. Its developer tries returning the matches early with "more coming", then tries one finished answer with a friendly note attached. The Claude Messages API rejects both with a 400 error.

The finder returns `tool_reference` blocks, and a call that returns them accepts one result only. The two attempts break different rules:

- In a running result (`status: "running"`) or a late result (a further result for the same call), the blocks return ``a `tool_result` that holds a `tool_reference` block``. This happens even if one such block is the only content.
- In a final result with text, an image or a document beside them, they return `cannot be mixed with other content`.

Answer each finder call with one final result once the tool has finished, and put only the `tool_reference` blocks in its `content`.